A workflow, as Claude Managed Agents (beta) uses the word, is a program written by the agent that a session runs. You describe the work, and the agent writes the program to match it. The program then runs other agents, gathers the result that each one returns, and combines those results. The feature that enables this is called dynamic workflows, and it lets an agent accept a task too large for one conversation, for example a review of hundreds of documents.